The arrow keys in Claude Slides, Claude's presentation editor, move the selected object when it's free-standing, meaning it isn't part of the slide's layout. Holding Shift makes the steps smaller. The ] key brings a free-standing object to the front and [ sends it to the back, on both Mac and Windows. When the arrow keys don't move an object, that object belongs to the slide's layout, which positions it for you. Ask Claude to move it.